A user who is scaffolding a block plugin, changing a theme, adding commerce to a site or starting a brand new WordPress project can do that work with Claude, and one marketplace listing on claude.com claims that Claude's code in each of these cases is clean and well-structured. The claim belongs to the listing for Build with WordPress, a plugin for making WordPress themes, plugins, custom blocks and online stores.